**Design note: what server downtime does to a risk detection check**

A team planning maintenance for a self-hosted Claude Managed Agents server needs to know how an interruption affects risk detection. The feature reviews agent sessions in checks, which run daily or when someone clicks **Run check**. A shutdown and a crash have different results.

**Shutdown during a check.** The check fails. If it was the daily check, the notification is delayed as well: after a restart fails a daily check, the email waits for the next daily check. Emails about flagged sessions go out only when a daily check finds new high-risk sessions, and a check that fails or reaches the spend limit sends nothing. Clicking **Run check** retries the review, but only daily checks trigger these emails.

A **Failed** label can have another cause. When the label's tooltip says that the server's setup stopped the check, the reason is in the server log.

**Crash during a check.** The interrupted check stays open and blocks new ones. It clears 20 hours after its start time. Turning risk detection off and on again has no effect on it, so the plan is to wait. During that period, the server log can show `waits for an open run`.

**Bringing a Docker Compose stack back up.** Maintenance runbooks should require two conditions for `docker compose up`. The terminal must have no `ANTHROPIC_`, `CMA_`, `SSL_CERT_`, or proxy variables set. The command must use the `COMPOSE_FILE` value or `-f` options that originally started the stack.